`zoom/rtms` is the main SDK repository for Zoom Realtime Media Streams (RTMS), and it is one of five official Zoom GitHub repositories that the `zoom-rtms` skill lists. The skill is part of the partner-built Zoom plugin in anthropics/knowledge-work-plugins. The other four are `zoom/rtms-samples`, which holds RTMSManager, boilerplates and AI samples; `zoom/rtms-quickstart-js`, the JavaScript SDK quickstart; `zoom/rtms-quickstart-py`, the Python SDK quickstart; and `zoom/rtms-sdk-cpp`, the C++ SDK.